**Q: German keyboard, Windows. Ctrl+/ won't show me the shortcut list in Claude Docs. Bug?**

It's expected on your layout. On keyboards where / is typed with Shift+7, such as German, Italian, and Nordic layouts, Ctrl+/ (Cmd+/ on Mac) is the numbered list shortcut. Press Escape to leave the text, then press ?, which opens the list whenever focus isn't in a text box.

On other layouts, Cmd+/ (Ctrl+/ on Windows) opens the Claude Docs shortcut list with focus anywhere inside a doc, even while you're typing or in a doc you can only view. Escape closes the list and puts you back where you were. From the artifact panel's header, that same shortcut opens Claude's own list instead, which doesn't cover artifacts.